**Q: What format does an MCP Apps interface use? Content type?**

HTML. The initial specification of MCP Apps, the Model Context Protocol extension that lets servers deliver interactive user interfaces to hosts, focuses on HTML resources with this content type:

```
text/html;profile=mcp-app
```

That was the choice in SEP-1865, created 2025-11-21. The proposal's reasons included that HTML is universally supported and well understood, has the simplest security model (the standard iframe sandbox), and was sufficient for most observed use cases. HTML was the starting point, and the design leaves room for other formats in future extensions. SEP-1865 is a historical record, so consult the current MCP specification for changes since finalization.